**Commit history: importing our Slack setup into Claude Tag Terraform**

These commit messages come from a repository that manages Claude Tag, Claude's settings in Slack, with Anthropic's Terraform provider. The resources call the Claude Tag API, a beta limited to Claude Enterprise organizations.

*Commit 1: Add import block for the incidents channel*

The channel is already set up, and importing keeps its stored settings. No resource block is written by hand. The `id` is Claude Tag's `slch_` ID, which differs from Slack's own channel ID.

```hcl
import {
  to = anthropic_beta_claude_tag_slack_channel.incidents
  id = "slch_011CZkZmRt4vNq8sHbYw2KdX"
}
```

*Commit 2: Check in generated channel.tf*

Output of `terraform plan -generate-config-out=channel.tf`, which wrote a resource block containing the stored settings. Reviewed the generated settings, then ran `terraform apply`.

*Commit 3: Delete the import block*

The apply is done, so the block can go.

*Commit 4: Import the workspace*

Same sequence as the channel, with two substitutions: `to` is an `anthropic_beta_claude_tag_slack_workspace` address, and `id` is the `slws_` ID returned by List Slack Workspaces. An organization owner connected this workspace earlier. The workspace resource manages the settings of a workspace that's already set up, whereas the channel resource can also set a channel up in Claude Tag. We imported because a first apply against an existing channel or workspace permanently clears stored settings that `settings` leaves out.

*Commit 5: Add a README note on destroying the workspace resource*

A teammate asked whether destroying `anthropic_beta_claude_tag_slack_workspace` wipes our setup. It doesn't: Claude Tag keeps both the workspace and its settings. The note covers the workspace resource only.